**Locating the edit that invalidated Claude's thinking**

A developer hunting for whatever broke a thinking block in a Claude API conversation only needs to look earlier than the first block reported. The culprit may be an altered system prompt or tool list, a message or block that differs, added or removed content, or prior thinking that was dropped or reordered. On preserved-thinking models like `claude-sonnet-5-6`, the prefix check's 400 error, "The block is bound to a different conversation", can state which of these happened. Read that explanation as a diagnostic hint, and keep program logic independent of it, since its phrasing may change.